A brewery's production assistant holds a long Claude API conversation about batches and fermentation logs. Now and then it hands a side job, such as condensing the history, to a helper call with its own short instructions and no tools. Each helper call reprocesses the whole history from scratch.

Prompt caching is a prefix match: a request reuses cached work only while its bytes match an earlier prompt from the very start, in the order `tools`, `system`, `messages`. A helper call for summarization, compaction or a sub-agent that rebuilds any of those opening values with a difference misses the parent's cache entirely. The fix is to copy three values verbatim and put the helper's instructions last:

```json
"model": <parent model>,
"tools": <parent tools>,
"system": <parent system>,
"messages": [
  ...history,
  {"role": "user", "content": "Condense the batch notes so far."}
]
```